**The Listen Labs plugin for Claude**

Listen Labs has a listing among the plugins in the Claude marketplace, where it appears under the tagline "Analyze user insights from Listen Labs." The plugin connects Claude to a person's Listen Labs studies so that work with those studies can happen inside Claude. Four activities are named on the listing: browsing Listen Labs studies, pulling response data, reviewing study designs, and surfacing analysis insights. All four are done directly from Claude.

The plugin carries out this work through tools, which are named operations that the plugin makes available to Claude. It provides five of them:

- `list_studies`
- `get_study_responses`
- `get_response`
- `get_study_analysis`
- `search_across_studies`

Two of the names, `get_study_responses` and `get_response`, refer to responses, one in the plural with the word "study" and one in the singular. The name `get_study_analysis` refers to analysis, `list_studies` to studies, and `search_across_studies` to searching across studies. The marketplace listing gives the five names without describing each tool separately.

The listing also states a purpose for the plugin. It invites users to make Listen Labs a native part of their research workflow, and it calls the result an AI-powered research assistant. According to the listing, that assistant helps a researcher synthesize qualitative findings faster and with deeper insight. The statement about speed and depth is the listing's own description of the plugin.